# Worked Example: A MYOB Business Asks for an Estimate and a 1099 List

Consider a business that passes the country check in Step 0 of tax-season-organizer, the US federal tax skill in Anthropic's Small Business plugin. Its ledger is MYOB, it pays contractors through PayPal and Stripe, and its financial year is not the calendar year.

**First request: an estimate for "last quarter."** The skill instructs Claude to settle the financial-year dates once, before pulling the profit and loss figures, and to reuse them afterwards. The owner has not said otherwise, so "last quarter" means a quarter of the financial year; "FYTD" would be read the same way. MYOB, which the skill reads without writing, supplies net profit with a monthly or quarterly breakdown and a prior-year comparison. The output states which basis the estimate is on, since the accountant needs that. MYOB could not have supplied bank balances, or anything older than the current financial year and the two before it.

**Second request: the list of contractors for 1099 preparation.** MYOB carries no contractor or payee detail and serves quarterly mode only. Claude is told to say so and fall back to PayPal, Stripe or a CSV.

From PayPal, the pull covers "Goods & Services" payments that the business sent during the tax year, not those it received. Each recipient's name or email, yearly total, transaction type ("Payment" or "Business Payment") and date are captured. A Friends & Family payment is dropped, as are refunds, disputes and transfers to the business's own accounts.

From Stripe, the pull covers transfers to external accounts. The recipient's name or ID and the yearly total are recorded, and the description or metadata is read to confirm that each payment was for services. Payouts to the business's own bank account are excluded.